**Q: My teammate cloned our repo, ran `ant apply` on the same agent file, and now we have two identical agents. What went wrong?**

Check whether `claude-lock.json` made it into git. Anthropic's `ant apply` records the ID of each Claude Managed Agents resource in that file, and later runs read it to update the same resources instead of creating duplicates. A clone that lacks the file has no record of your agent.

The location matters too. The first run writes `claude-lock.json` in the directory where the command is run, so a first run from a subfolder leaves it there. Run `ant apply` from the repo root, commit the lock file, and have everyone run from that same directory.